AWS's Web Search Tool gives an agent built with Claude Managed Agents (beta) a way to search the web on Amazon Bedrock. The agent uses it through Amazon Bedrock AgentCore Gateway. This option matters because `web_search`, the web search tool that is built into the Managed Agents agent toolset, is not available on Amazon Bedrock.